**Q: My Claude Code teammate came back after stopping but lost its role's tools and instructions. I trusted the parent folder of the repo, so shouldn't that cover it?**

Trusting a parent folder doesn't count. In Claude Code's experimental agent teams, an in-process teammate (one viewed through the agent panel) that is no longer running is brought back when Claude messages it. If its subagent definition came from a project's `.claude/agents/` directory or an `--add-dir` directory, Claude Code re-applies the definition only when you've trusted the folder the agent file is in. Until then, the teammate returns with none of the definition's tools or instructions. It keeps only the tools that Claude Code adds to every in-process teammate. Trust the folder that holds the agent file to get the definition re-applied.